An internal auditor at a manufacturing company knows that Anthropic lists several credentials, but a list of names is not enough for his file. He has been saving screenshots of web pages as a stopgap while his colleagues pilot Claude for Work, and he wants actual documents.

Anthropic's Trust Portal is the place for this. It serves two purposes: it provides more information about Anthropic's compliance credentials, and it is where copies of the compliance documentation are requested. The auditor visits the Trust Portal and submits his request there.

The credentials that Anthropic maintains for commercial products such as Claude for Work and the Anthropic API are a HIPAA-ready configuration (BAA available), ISO 27001:2022 for Information Security Management, ISO/IEC 42001:2023 for AI Management Systems, and SOC 2 Type I & Type II.